Why would a nightly job that reads rate limits for each Claude workspace never check the default workspace? The likely cause is the step that gathers workspace IDs, because the default workspace is returned only when `include_default=true` is sent. For a manual check, workspace IDs are shown in the Claude Console under `platform.claude.com/settings/workspaces`. For automation that feeds the Rate Limits API workspace endpoint, the IDs come from the List Workspaces endpoint, called with that parameter.